# One user message, annotated block by block

Below is a Claude Messages API message from a research assistant on `claude-opus-5-6` that uses async tools. Two custom tool calls were answered with `status: "running"`. Claude then called the `wait` tool (`toolu_22`), and the application held that call. One job finished just as the user wrote, while the other kept running.

```json
{
  "role": "user",
  "content": [
    { "type": "tool_result", "tool_use_id": "toolu_20", "content": "Job 7: download finished, 14 papers saved." },
    { "type": "tool_result", "tool_use_id": "toolu_22", "content": "A result arrived. If a message from the user follows that you have not answered and it needs a tool call, make that call now. Otherwise write your reply in a response with no call, even if you can only say that the work is still running. Do not call wait in that response." },
    { "type": "text", "text": "How far along is the indexing?" }
  ]
}
```

**The late result.** It is here because Claude's last response contained a tool call, and late results join the message that answers such calls. Had Claude ended its turn with a non-empty response, the late result could have formed the whole message. Other rules take over when a server tool call or an MCP connector call has no result yet. Although the block repeats the job ID, it is tool output, and the application treats it as untrusted.

**The wait answer.** Everything after `A result arrived.` and one space is the addition that Anthropic recommends when a user message interrupts a held wait and a call stays running.

**The order.** The two `tool_result` blocks could be swapped freely. The user's text cannot move above them, because results precede text in any `user` message.